The ad dashboard tells a plumber named Gus that leads are arriving at a good price. He has spent the week waiting for calls that never came, and he is unsure which to believe.

The ad-manager skill in Anthropic's Small Business plugin takes a side. When everything looks fine but the phone is quiet, its diagnostics reference says, "Trust the phone." It then lists three things to check:

1. Whether the lead form is broken.
2. Whether leads are going to a mailbox nobody reads.
3. Whether the tracking is double-counting.

Each check covers a way that healthy-looking metrics and real enquiries can come apart. For Gus, that means finding out whether his form works, which inbox receives its submissions and who reads it, and whether the reported lead count includes the same lead more than once.